An e-learning platform generates quiz questions with Claude and offers teachers a "quick" or "thorough" toggle. The toggle maps to one of these two settings:

```
thinking: {"type": "disabled"}
thinking: {"type": "enabled", ...}
```

After the developer points the app at `claude-opus-5-5`, both positions of the toggle fail.

Claude Opus 5.5 launched on September 22, 2026 with always-on adaptive thinking, meaning that thinking can't be disabled on this model. Each of the two settings above returned a 400 error, so swapping one for the other doesn't help. The correct request for Claude Opus 5.5 omits the `thinking` field altogether. The teachers' toggle can stay in the interface, rewired to the effort parameter, which is the control for thinking depth on Claude Opus 5.5.